# Recipe: resuming a saved chat log with the Claude TypeScript SDK

**Problem.** A user returns the next day, and the application has the earlier conversation on record. The next request to the Claude API should continue from it.

**Step 1: check the opening entry.** The `messages` array has to begin with a `user` message, so confirm that the log does.

**Step 2: leave repeated roles alone.** Strict alternation is not required. If the log shows two `user` or two `assistant` entries back to back, the API accepts them and folds them into one turn.

**Step 3: send the log with the new question last**, typed as `Anthropic.MessageParam[]`, inside a `try` block.

```typescript
import Anthropic from "@anthropic-ai/sdk";

const client = new Anthropic();

const messages: Anthropic.MessageParam[] = [
  { role: "user", content: "My name is Alice." },
  { role: "assistant", content: "Hello Alice! Nice to meet you." },
  { role: "user", content: "What's my name?" },
];

try {
  const response = await client.messages.create({
    model: "claude-opus-5-6",
    max_tokens: 16000,
    messages: messages,
  });
  for (const block of response.content) {
    if (block.type === "text") console.log(block.text);
  }
} catch (error) {
  if (error instanceof Anthropic.RateLimitError) {
    console.error("Rate limited - retry later");
  } else if (error instanceof Anthropic.AuthenticationError) {
    console.error("Invalid API key");
  } else if (error instanceof Anthropic.BadRequestError) {
    console.error("Bad request:", error.message);
  } else if (error instanceof Anthropic.APIError) {
    console.error(`API error ${error.status}:`, error.message);
  }
}
```

**Step 4: let the exception class name the failure.** The classes come with the default `Anthropic` import from `@anthropic-ai/sdk`. Use `instanceof` on them and never compare the text of the error message.

| Class | Meaning |
|---|---|
| `Anthropic.RateLimitError` | Rate limited; try again later |
| `Anthropic.AuthenticationError` | The API key is invalid |
| `Anthropic.BadRequestError` | The request is bad |